"The transcript is fine, but I can't tell who said what," a debate coach tells Lena, the volunteer who wrote the club's Zoom bot. The bot currently takes in everyone's voices blended together.

The Zoom Meeting SDK offers a second audio callback on `IZoomSDKAudioRawDataDelegate`, the class a bot subclasses to receive raw sound. Where the mixed callback carries all participants at once, `onOneWayAudioRawDataReceived(AudioRawData* data, uint32_t node_id)` carries the audio of an individual participant, together with a `node_id`. The meeting-bots guide in the partner-built Zoom plugin for Claude describes this stream as useful for speaker identification, and its example hands both values to a speaker-identification component:

```cpp
void onOneWayAudioRawDataReceived(AudioRawData* data, uint32_t node_id) override {
    // Individual participant audio - useful for speaker identification
    speakerIdentifier.process(node_id, data);
}
```

Lena overrides this method in her delegate and subscribes the delegate after the bot joins.